An events producer has a page of loose worries about a new staging contractor and no sense of which ones matter most or what to do about them.

The `/vendor-review` skill in Anthropic's Operations plugin (repository anthropics/knowledge-work-plugins) puts risks into a table in its output template:

```markdown
### Risk Assessment
| Risk | Likelihood | Impact | Mitigation |
|---|---|---|---|
| [Risk] | High/Med/Low | High/Med/Low | [Mitigation] |
```

Each risk takes one row and receives two separate ratings on the same three-step scale of High, Med or Low. One rating is for likelihood and the other is for impact. The final column lists a mitigation, which is a step that reduces the risk. With two ratings per row, the producer can tell a probable but minor problem from an unlikely but serious one. He gets the table by running `/vendor-review` with the contractor's name or proposal.